**When the bare name `node` is not enough for an MCP server in Claude for Desktop**

Claude for Desktop starts a Node-based Model Context Protocol (MCP) server, such as the TypeScript weather example, by running `node`, and it may have to be given the executable's complete location rather than the short name. On Windows, `where.exe node` reports that location, while `which node` does so on macOS and Linux. The result replaces `node` as the value of `command` in the server's entry in `claude_desktop_config.json`.